The "My Account" button in the App Store, or your photo, sits at the top of the screen and leads to pending updates for Claude for iOS. After tapping it, scroll down to see those updates. This is the route to take when updating the Claude app manually. If your organization installed Claude for Intune, the managed version of Claude for iOS for Enterprise plans, through Intune, your IT team controls when updates happen.